One connector and two skills make up a Claude marketplace plugin for Google Tag Manager work. The address api.markifact.com is where the connector, called Markifact, connects. Of the skills, google-tag-manager handles tasks such as container audits and tracking changes, while getting-started offers guidance on using the plugin. Together these three items are the listed contents of Google Tag Manager by Markifact.